Omitting the `anthropic-version` header from a Compliance API request has different results on different endpoints. Some of the `/v1/compliance/*` endpoints return a 400 `invalid_request_error`. The others accept the request and process it as version `2023-06-01`. Always sending the header, set to an available version such as `2026-10-21`, lets the same code work on every endpoint of Anthropic's Compliance API.